Staff at a catering company use claude.ai to draft menus and quotes, and they have asked their part-time developer for two things: spreadsheets and Word files straight from chat, and consistent use of the company's portion-costing method. The developer budgets a day of configuration for each.

Only the second takes work. Pre-built Agent Skills, Anthropic's packaged instructions for PowerPoint, Excel, Word and PDF tasks, are active on claude.ai when someone creates documents, and Claude uses them with no setup.

The costing method calls for a custom Skill, a directory built around a `SKILL.md` file, and claude.ai attaches three conditions to that. The Skill is uploaded as a zip file. The account is on a Pro, Max, Ultra, Team or Enterprise plan. Code execution is enabled.